**Q: If I don't specify a version when attaching a skill, which one does my agent get? I also thought pinning was only for custom skills.**

You get `latest`. The `version` field (`Version` in C# and Go) of an entry in a Claude Managed Agents (beta) `skills` array is optional, and it defaults to `latest` when omitted. You can either pin it to a specific version or write `latest` explicitly.

Pinning isn't limited to custom skills: `version` applies to both pre-built Anthropic skills and custom ones. These two Python entries for the Excel skill are equivalent:

```python
{"type": "anthropic", "skill_id": "xlsx"}
{"type": "anthropic", "skill_id": "xlsx", "version": "latest"}
```